A team that refuses every form of AI/ML training right still ends up with seven written entries, since a blanket "Hard no across the board" is valid only when recorded explicitly as seven hard nos rather than one. Each dimension gets its own position in the `## AI/ML training rights` section of the team's practice profile. That recording rule is part of the cold-start-interview skill for the commercial-legal plugin in Anthropic's claude-for-legal repository.